**`user.tool_result` and `agent.tool_result` on Amazon Bedrock**

`user.tool_result` and `agent.tool_result` are two event types returned by the beta List Events endpoint (`GET /anthropic/v1/sessions/{session_id}/events`) for Managed Agents sessions on Amazon Bedrock. Either one can carry the result of a built-in tool call, so client code that reads the event list should handle both. A request filtered to those results names the two types together:

```
GET /anthropic/v1/sessions/{session_id}/events?types[]=user.tool_result&types[]=agent.tool_result
```